Folder names like `/tmp/x1` and `/tmp/x2` have crept into the agent setup of a knitting-pattern marketplace, and the team keeps forgetting which project sits where. When Claude Managed Agents mounts a GitHub repository into a session, the Java SDK lets the developer pick the location with `.mountPath(...)`. Anthropic's Java examples follow one pattern: a directory under `/workspace` that carries the repository's name.

| Repository | `mountPath` |
|---|---|
| `org/repo` | `/workspace/repo` |
| `org/frontend` | `/workspace/frontend` |
| `org/backend` | `/workspace/backend` |

Written out for the marketplace's server code, the pattern looks like this:

```java
BetaManagedAgentsGitHubRepositoryResourceParams.builder()
    .url("https://github.com/org/backend")
    .mountPath("/workspace/backend")
    .authorizationToken("ghp_your_github_token")
    .build()
```

Each repository on a session has its own path. The resource is part of the `SessionCreateParams` passed to `client.beta().sessions().create(...)`, in the SDK's beta namespace.